**My understanding is that a Stop hook in Claude Code can't tell Claude to keep working without the message being flagged as a hook error. Still true?**

That understanding is out of date. In Claude Code 2.1.163, released June 4, 2026, Stop and SubagentStop hooks gained the ability to return `hookSpecificOutput.additionalContext`. A hook that returns this field gives Claude feedback and keeps the turn going, and the result isn't labeled a hook error. For instance, a Stop hook could use the field to tell Claude that a step of the task is still unfinished. The change covered both hook types, so a SubagentStop hook can return feedback through the same `additionalContext` field inside `hookSpecificOutput`.